**A handover conversation about an inherited US-only Claude workspace**

Priya was taking over a Claude API service from Tomas. Their organization had once opted out of global routing, a legacy setting that kept inference in the US.

**Priya:** None of our calls pass `inference_geo`. Where is inference running?

**Tomas:** On US-based infrastructure. That parameter picks the geography for one request, but our workspace fills it in. Anthropic migrated the workspace automatically to `allowed_inference_geos: ["us"]` and `default_inference_geo: "us"`.

**Priya:** Did you have to patch anything when that happened?

**Tomas:** Not a line. Every request made with the workspace's keys kept running in the US, and the requirements we already had are still enforced, now through those two settings.

**Priya:** Suppose our residency requirements change. What would we gain by leaving US-only?

**Tomas:** Global routing offers better performance and availability. It's also billed at standard pricing, while `"us"` costs 1.1x the standard rate on Claude 4.6 and later models.

**Priya:** Could I just send `inference_geo: "global"` from the code?

**Tomas:** Not yet. A geo outside the allowed list returns a 400 error. In the workspace's inference geo settings, you'd add `"global"` to the allowed geos and set `default_inference_geo` to `"global"`.

**Priya:** We also run nightly jobs through the Batch API. Is the geo chosen once for the whole batch?

**Tomas:** No. The Batch API supports `inference_geo` request by request. With both geos allowed, one batch could hold some requests marked `"us"` and others marked `"global"`.